The Message Batches API, reached at `POST /v1/messages/batches`, is the part of the Claude API that handles Messages API requests asynchronously. A developer submits a group of requests as one batch, the platform processes them in the background, and the developer collects the results afterward. Requests sent this way are billed at 50% of standard prices.